# Troubleshooting: A Result from Claude Misses What You Needed

**Situation.** Midway through a project with Claude, a response feels wrong, but you can't yet say why.

**Approach.** The AI Fluency Framework, from Claude Academy's course "AI Fluency: Framework Foundations," divides both Description (saying what you need) and Discernment (evaluating what you get) into the same three parts: Product, Process and Performance. Checking the response against each part helps locate the problem.

| Check | What you examine | Example finding |
|---|---|---|
| Product Discernment | The output itself | The summary runs three pages and you needed one. |
| Process Discernment | How Claude approached the task | Options were ranked before the criteria were set. |
| Performance Discernment | Whether Claude's behavior is the most helpful for your need | The replies are encouraging, but you wanted pushback. |

**Fix.** Move to Refine, the step of the Description-Discernment loop that follows Discern. It has three actions:

1. Tell Claude what worked and what didn't.
2. Clarify or adjust your description where needed.
3. Ask for further iterations until the result satisfies you.

**When the finding is about Performance.** Look again at your Performance Description, the part that specifies the collaborative behavior you want from Claude. It covers choices such as concise versus detailed, challenging versus supportive, and a focus on ideas versus a focus on analysis. For the third example in the table, the refinement might be: "The structure of your comments is useful, so keep it. Be more challenging from here on, and concentrate on analyzing my argument instead of suggesting new ideas."

Evaluate the next response with the same three checks, and refine again if it still falls short.